**Q: So the On-Call Kit's trial period is a couple of weeks, and then Claude goes live automatically?**

That's a misreading. Anthropic's On-Call Kit starts in shadow mode, and leaving it depends on evidence, not on a fixed number of weeks. During shadow, Claude posts its diagnoses to a separate review channel while your humans handle incidents exactly as they did before. The arrangement lets the team grade Claude's work without depending on it. You graduate it once it clears the accuracy bar in `eval/replay.md`. The two-week figure you may be thinking of applies to the alert-watch routine, where two weeks in shadow triggers a mandatory review, not automatic graduation.